**Failures a simple Managed Agents tool loop does not cover**

Imagine a person deciding whether to approve a custom tool call in Claude Managed Agents when an interrupt closes that call: a simple Python client goes on to run the tool anyway. The same client halts when a tool errors or a send fails, and has no recovery for a dropped stream or a restart. These gaps belong to the basic streaming loop, a single pass over `client.beta.sessions.events.stream` that branches on `evaluated_permission`.